An Anthropic organization ID decides who can connect an Amazon S3 bucket for customer-owned storage. This Enterprise Frontier Safeguards (EFS, in beta) feature keeps a workspace's Sealed Safety Data in a bucket in your own cloud account. The IAM roles that give Anthropic access to the bucket accept the ID of one organization only, the one whose workspaces will use the bucket. Sign in to the Claude Console in that organization first, and then connect the bucket from there.